A failed query does not shut down the Rust chatbot from the Model Context Protocol (MCP) client tutorial. When `process_query` returns an error, the `chat_loop` method writes it to the terminal after `Error: ` and goes back to the prompt for the next query. Every layer of `anyhow` context attached to the error shows up in a single line of output, and the format string responsible for that is `{:#}`.

```rust
Err(err) => println!("\nError: {:#}", err),
```